The limit named `limits.model_call_timeout` has a default of 20 minutes in self-hosted Claude Managed Agents. It serves as the target for timeouts outside the server when model replies don't stream. In that case, raise the read timeout of the model gateway to match it, and do the same for the gateway's proxies. If the limit has been changed from its default, match the configured value rather than 20 minutes.